A platform developer's dashboard labels a repository "access revoked" whenever it drops off the read-only list for Claude Code. A teammate objects, since Claude Code just pushed a commit to one of those repositories.

The label assumes too much. The dashboard uses the Compliance API feed (`GET /v1/compliance/activities`), where `ccr_agent_proxy_profile_updated` records edits to a Claude Code agent proxy profile, a named bundle of access policy. In a `github_access_changes` entry, `read_only_repo_ids_removed` lists numeric GitHub repository IDs that are no longer read-only. That covers two opposite cases: the profile can now write to the repository, or it can no longer read it.

He can look for the same ID in `repo_ids_added`, which identifies repositories the profile can now read and write to. `read_only_repo_ids_removed` holds at most 100 IDs, and it is empty when `read_only_repo_count` is not included.